**Is there any API resource that the read wildcards in the managed policies for Claude Platform on AWS leave out?**

There is one group: resources under Safety Cases. The `Get*` and `List*` wildcards in `AnthropicReadOnlyAccess`, `AnthropicInferenceAccess` and `AnthropicLimitedAccess` make every other API resource readable to a principal holding any of those three policies. Some readable resources still withhold secret values, such as a vault's credential secrets or a webhook's signing secret.

When a principal should read less than that, replace the managed policy with a custom policy that lists only the actions it needs. A role that just looks up models, for example, could be given `aws-external-anthropic:GetModel` and `aws-external-anthropic:ListModels` in place of the wildcards.